**Q: What does "AI-nization" mean at Rakuten?**

"AI-nization" is Rakuten's name for its company-wide effort to infuse AI into everything it does for customers, business partners, and employees. Anthropic's July 2026 article about Rakuten and Claude Fable 5 described it as the project through which Rakuten was remaking itself around AI. The term is broader than any single tool or department, since it covers all three groups. One example from the same article was Rakuten's deployment of Claude Managed Agents across product, sales, marketing, and finance.